**My agent can't save edits to the spreadsheet I attached. Permissions bug?** *Self-hosted Claude Managed Agents, file attached as a session resource.*

That's the intended behavior. With the Files API, in preview on self-hosted servers, a file attached as a session resource is copied into the sandbox under `/mnt/session/uploads`, and it's read-only there. Results travel the other way through `/mnt/session/outputs`: anything the agent writes under that directory can be downloaded by clients. The server itself informs the agent about the outputs directory. So the agent reads your spreadsheet from uploads and writes the edited version to outputs. This relies on file copying, which starts with the Files API on Docker Compose and is turned on separately on Kubernetes.